Weeks after her small fix was merged without a changelog note, Fatima sees that a release went out and the package she changed wasn't part of it. She wants to know why.

The shared rules in the anthropic-sdk-rust `CLAUDE.md` cover the case where PRs add changelog entries and `.version-manifest.json` lists several packages. Each package then has its own `CHANGELOG.md` and its own `.changelog/` directory, and a PR adds an entry to every package that it changes.

A release leaves out a package whose `.changelog/` holds no file. A change merged with the `skip-changelog` label therefore ships only once another change has added an entry for that package. Fatima's fix used that label and nothing else had added an entry for the package, so it waits until another change does.